**Q: I copied the self-improvement loop from the Claude Cookbook's text-to-SQL notebook. If it prints "SQL executed successfully!", I can trust the answer is correct, can't I?**

Not on that basis alone. The loop in the Text to SQL guide (Python, September 23, 2024) asks Claude for a rewrite only when executing the SQL raises an exception. Its check treats any query that runs as a success:

```python
def execute_sql_with_feedback(sql):
    try:
        result = run_sql(sql)
        return True, result, "Query executed successfully."
    except Exception as e:
        return False, None, str(e)
```

`run_sql` is the guide's helper for executing a query, and nothing here compares the returned rows with the user's question. The guide cautions that a SQL query might be written correctly yet not give the right answer. It covers evaluation separately, with a framework built on Promptfoo, an open source LLM evaluation toolkit.